Gordon, who owns a roofing company, sees that one campaign costs far more than his others and says to shut it off. It happens to be the only one bringing in any calls.

In Anthropic's small-business plugin, the Change Playbook of the ad-manager skill calls pausing the safest change and the one owners most want. Pausing still needs an approval gate, meaning an explicit yes from the owner before it happens, because it stops lead flow.

The playbook adds a specific warning for Gordon's case. Claude is told never to pause the only campaign producing results, even if it looks expensive, without saying plainly that it is the only one working. Gordon can still choose to pause it, but he first hears that his other campaigns are producing nothing, and he sees the expected loss of leads beside the saving.